A general counsel is asked by an impatient sales director whether AI-drafted legal documents can go straight to customers without a lawyer reading them.

For Claude for Legal, Anthropic's plugins in the repository anthropics/claude-for-legal, the answer is no. The repository's QUICKSTART.md states: "Every output is a draft for attorney review." It divides the work between the plugins and the lawyer. The plugins flag what they are unsure about, mark citations by source, and gate anything irreversible. A lawyer reviews, verifies and takes responsibility.

QUICKSTART.md describes the benefit as speed: the plugins make the review faster and do not replace it. The general counsel tells the director that each draft still passes through an attorney before anyone relies on it.